**Q: Writing a unit test here. It should fail only when `stop_sequence` is left out of the response entirely, yet `is None` also trips when the value is null. Which check belongs in the test? (Anthropic Python SDK)**

Test membership in `model_fields_set` on the response. In the Anthropic Python SDK, a documented response field reads as `None` in two situations: the Claude API sent `null`, or the API never returned the field. An `is None` comparison cannot separate those cases, so add a second test:

```python
from anthropic import Anthropic

client = Anthropic()
response = client.messages.create(
    model="claude-opus-5-6",
    max_tokens=1024,
    messages=[{"role": "user", "content": "Name a color"}],
)
if response.stop_sequence is None:
    if "stop_sequence" not in response.model_fields_set:
        print("absent from the response")
    else:
        print("present, with the value null")
```

The inner condition is true for an absent field and false for a null one, so make your test fail on the first branch.